HTTP 400 is all that a veterinary triage assistant gets back after its developer typed a beta name from memory. The Python code calls `claude-fable-5-2`, names `claude-opus-4-8` as the model to take over after a safety refusal, and sends a `server-side-fallback-` value with the wrong date on the end.

The Claude API recognizes exactly two values with that prefix: `server-side-fallback-2026-06-01` and `server-side-fallback-2026-07-01`. Any other `server-side-fallback-*` string returns a 400, so the date must be copied exactly.

```python
response = client.beta.messages.create(
    model="claude-fable-5-2",
    max_tokens=16000,
    betas=["server-side-fallback-2026-07-01"],
    fallbacks=[{"model": "claude-opus-4-8"}],
    messages=[{"role": "user", "content": "..."}],
)
```

The `fallbacks` parameter that these betas enable re-runs a declined request on the fallback model. Either value suits the array form shown here, while `fallbacks="default"` needs the `-2026-07-01` one.